When a user types a question and attaches a report, a verdict server can see both parts in one entry with `role` set to `user`. The typed words come as a `text` block in the entry's `content` array. The report comes as an `attachment` block with `file_name`, `media_type`, `size_bytes` (possibly null), and `text`. Such entries, covering the conversation as far as the current model call, make up the `messages` array of the prompt frame that Inference hooks send to a Claude Enterprise organization's AI security server.